Matching a data request to an Anthropic API is easier once the request is sorted by kind. Token usage and cost, as opposed to product analytics, points to an API that works for Claude Enterprise and Claude Console organizations both: the Usage and Cost Analytics API. Raw activity events, the content of conversations, or the actions of individual users fall under governance and auditing, which points to the Compliance API.